A Claude agent that hits a hidden call cap gets cut off before it writes an answer. An agent that is only shown a clock has no protection once a call stalls, since nothing enforces the clock. These are the failures of a stop on its own and of a signal on its own. Combining the two kinds of limit lets the model wrap up in time while the code or the API still holds the boundary.